**An alert that quietly stopped firing**

Viktor's PHP job checks the scan results of his team's plugins and posts a chat message when one is flagged for exposed credentials. The messages stopped after an upgrade, yet the logs show no exception.

The cause is the plugins field `content_scan.reason`. In version 1.21.0 of the Anthropic PHP SDK (2026-12-14) it became an enum, a fixed set of named values, and those values changed from kebab-case (hyphens) to snake_case (underscores):

| Old value | New value |
|---|---|
| `credential-exposure` | `credential_exposure` |

Code that compares the old strings stops matching, with no error, which is why nothing appeared in the logs. Viktor updates this comparison to `credential_exposure`, then searches the project for every other hyphenated `content_scan.reason` value and converts each to its underscore form.